The Admin keys page in the Claude Console (`platform.claude.com/keys/admin-keys`) is where a disabled Console Admin API key is re-enabled for use with the Claude Compliance API. Compliance Access Keys are handled elsewhere, in claude.ai under **Organization settings** > **API** (`claude.ai/admin-settings/api-access`). When the parent organization is enrolled in Centralized Management, a key that works across all organizations is re-enabled by a parent organization owner at `admin.claude.com/api-keys`. Deleted keys cannot be restored on any of these pages.